To verify that Claude Desktop on a managed computer has picked up a Claude Enterprise organization's HIPAA configuration, refresh the app first, either by reloading it or by signing in a second time. Mac users have one more step, which is opening the sidebar so the indicator is visible. The confirmation is a label in the app's title bar that reads **HIPAA configured**. Run this check only after the configuration has been applied to the organization.